No system prompt, no tool definitions, no earlier messages: a follow-up turn on a server-held Claude conversation carries only what was added since the last response. The server already has `system` and `tools` from the request that created the conversation. What the follow-up does need is a pointer to the response before it:

```json
"thread": {"type": "continue", "previous_message_id": "<previous id>"}
```

Fill in the previous response's `id`, which is different on every turn, and send the `message-threads-2026-08-12` beta header. This is the continue request of a message thread, a beta feature of the Messages API.